**Q: Coming from another framework where workers hand off to other workers in a chain. Does subagent delegation in Claude Managed Agents behave like that, and who picks the next step?**

No chain forms. With subagents in Claude Managed Agents (multiagent orchestration, in beta), delegation goes exactly one level deep, so a subagent cannot pass its task down to a further subagent. Control stays with the agent that the session runs. That agent hands out the tasks, reads the report from each subagent, and determines what happens next. If a research subagent's report shows that a second task is needed, the delegating agent is the one that assigns it.